A gym manager's approved plan has twelve social posts. At the default of 3 candidate designs per Canva-bound row, that projects to 36 designs. The canva-creator skill in Anthropic's small-business plugin sets a threshold for this case: if the projected total exceeds 30 designs, Claude is to recommend single-candidate mode upfront, because large campaigns run out of headroom fast.

The decision stays with the owner. Before Stage 1, the posting calendar, starts, the number of candidates per row can be set to 1, 2 or 3, and saying "single candidate" selects 1. That choice would bring the gym's total down to 12 designs. The timing matters, because the skill locks the chosen value for the entire session.